**What the client learns in URL mode elicitation**

URL mode elicitation in the Model Context Protocol (MCP), version `2026-07-28`, has a server supply a URL for the user to open. The client learns one thing from it: whether the user consented. The interaction itself stays between the user and the target site. It happens out of band, meaning that its data never passes through the client. If the user enters credentials on the page that the URL leads to, the client does not receive them.